Marta photographed the paper warranty for her shop's espresso machine, saved the scan as a PDF, and loaded it into an app her nephew built on the Claude API. Claude answers her questions about coverage, but no supporting quotes appear. Her nephew confirms that the document block includes `"citations": {"enabled": True}` and suspects a bug.

Nothing is broken. Citations attach quotes from a document to Claude's answer, and Claude can cite only text. A scanned PDF with no text in it offers nothing to quote. Claude can still answer questions about images and such scans, whether a warranty or a signed lease, but it can't cite them even with citations enabled. Those answers have no quotes to check. To get quotes, the app needs the warranty as plain text or as a PDF that contains text.